**If I kick Claude out of a Slack channel for a month, do we lose everything it remembers and the routines we built?**

You don't lose the memory or the routines. Asking Claude Tag to stay quiet, removing it with `/remove @Claude`, and turning off the switch for a channel, workspace, or organization all delete no data. Removal only stops Claude responding in the channel. The channel's memory and routines stay on record, and re-adding Claude restores them.

Sessions have one caveat. If your organization has a retention period for sessions, the channel's sessions can still be deleted after any of these steps, once they've been inactive for longer than that period. Compare the length of your pause with that period.